**Worked example: one customer links to a product through Linked billing**

Linked billing is a feature of Claude Platform OAuth (in beta) that lets a customer pay through its own Claude organization for the Claude usage in someone else's product. In this example, a vendor runs a meeting-notes product, and Dana works at one of the vendor's customers, where she holds the Billing role in the company's Claude organization.

1. Inside the product, Dana clicks the "Link your Claude organization" button. Her browser passes the click to the vendor's back end.
2. The back end redirects her browser to Claude's approval page, hosted on `auth.claude.com`.
3. Dana signs in there and approves the vendor's OAuth app, which is the product's registration with Anthropic. She can do so because approval is open to the Admin and Billing roles. A colleague holding neither role could not approve.
4. `auth.claude.com` redirects the browser back with a one-time code, and the browser delivers that code to the back end.
5. The back end sends the code to `auth.claude.com` and receives the connection ID and OAuth tokens in return.

After step 5, Anthropic can bill Dana's organization for the requests that the vendor's back end makes for her company.

The connection named in step 5 is the tie between the customer's Claude organization and the vendor's app. Dana's single approval created it, and it lasts until her company or the vendor ends it. Developers familiar with OAuth will recognize the five steps as the authorization code flow with PKCE.